**Q: Do I need separate path rules for Write, NotebookEdit and MultiEdit in Claude Code, one per tool?**

No. `Edit` rules cover all file-editing tools in Claude Code, so `Edit(path)` is the form to use. File permissions are checked against `Edit` and `Read` rules only, which means `Write(path)`, `NotebookEdit(path)`, and the legacy `MultiEdit(path)` are never consulted and draw an "is not matched by file permission checks" warning. Replace each of them with an `Edit` rule on the same path:

```text
Write(docs/**)          ->  Edit(docs/**)
NotebookEdit(docs/**)   ->  Edit(docs/**)
MultiEdit(docs/**)      ->  Edit(docs/**)
```

Only rules with a path need this change. A bare tool name such as `Write` is matched at the tool level and can stay.